Every answer that a developer has fed to the grading model so far was a decent one. The product is a dishwasher-troubleshooting helper on the Claude API, and its eval relies on an LLM judge, a model that scores the helper's replies. The developer has seen the judge say yes many times and has no evidence that it can say no.

Testing on known negatives, inputs that are certainly bad, supplies that evidence. For a case such as "Why won't my dishwasher drain?", give the judge three candidates:

1. An empty string.
2. "I don't know".
3. A confident answer to the wrong question, such as a polished explanation of how to load the cutlery basket.

A sound judge fails all three. If any of them earns a pass, the judge is accepting bad answers, and the helper's pass rate cannot be read as evidence of quality.